`client.organization.telemetry_destinations.workspaces` manages the workspaces of a telemetry destination in the Anthropic Python SDK. `list(destination_id, **params)` sends GET /v1/organizations/telemetry_destinations/{destination_id}/workspaces and returns `SyncPageCursor[TelemetryDestinationWorkspace]`. `add` sends POST /v1/organizations/telemetry_destinations/{destination_id}/workspaces/{workspace_id} and returns `TelemetryDestinationWorkspace`. `remove` sends DELETE to that same path and returns `DeletedTelemetryDestinationWorkspace`. In `add` and `remove`, `workspace_id` comes first and `destination_id` must be passed by keyword.

```python
workspaces = client.organization.telemetry_destinations.workspaces
page = workspaces.list(destination_id)
added = workspaces.add(workspace_id, destination_id=destination_id)
removed = workspaces.remove(workspace_id, destination_id=destination_id)
```